**Troubleshooting: No Skills or Add Option When Uploading the Prior Auth Review Sample Skill in Claude.ai**

**Symptom.** You are an individual Claude user trying to upload the Prior Auth Review sample skill, which reviews prior authorization request packets. Either skills do not appear in Claude.ai, or the Add option is missing.

**What the normal path looks like.** You download the ZIP file for prior-auth-review-skill, review the skill thoroughly, and edit it to fit your workflow. Next you open skills in Claude and select Add. From there you choose the upload option and select the skill zip file.

**What to check.** Search Settings for "Code execution" and make sure that it is on. Then return to skills in Claude and look for Add again.

**If you are on a Team or Enterprise plan.** Contact your team admin about the missing option.

**If you are the Organization Owner on a Team or Enterprise plan.** The relevant controls are at the organization level. Open Organization settings, type "Skills" into the search, and click the first result. Two switches matter there, one for skills and one for code execution, and both need to be turned on before you upload the skill for the organization.

**Before retrying the upload.** Confirm that the preparation is finished. Organization Owners and individual users begin the same way: the ZIP download comes first, the thorough review and workflow edits come second, and the upload follows those two steps.